Lena streams auctions through her own site and wants the word "Live" in the top corner of the auctioneer's video. She needs the smallest working pattern to start from.

The Zoom plugin's reference for the Zoom Video SDK for Web shows one using `VideoProcessor`, the class that modifies frames before transmission:

```javascript
// video-processor-worker.js
class MyVideoProcessor extends VideoProcessor {
  constructor(port, options) {
    super(port, options);
  }

  processFrame(input, output) {
    const ctx = output.getContext('2d');
    ctx.drawImage(input, 0, 0);
    ctx.fillStyle = 'white';
    ctx.font = '24px Arial';
    ctx.fillText('Live', 20, 40);
    return true;
  }
}
```

The constructor accepts `(port, options)` and passes both to `super`. Inside `processFrame`, the code gets a 2D context from `output`, draws the original frame at position 0, 0, and then writes the overlay text with `fillText`. The method finishes by returning `true`.